**Our internal apps all became web apps. Is computer use still the best tool?**

*We built on Claude's computer use tool when half our workflow was native desktop software. Now every step happens in a browser tab. Should we reconsider?*

Yes, take a look at the browser use tool. For a task that never leaves the browser it is the closer fit, because it lets Claude navigate, read and interact with webpages in your own browser environment.

The computer use tool gives Claude screenshot, mouse and keyboard control of a whole desktop environment, which matched your earlier mix of native applications. The deciding question is whether the work stays inside webpages. If every step now does, the browser use tool fits. If a step still reaches out to a desktop application, that step calls for computer use.